**Q: Claude Desktop stopped asking before using some Microsoft 365 and Slack tools. Bug? How do I get the prompts back?**

It was a deliberate change to `managedMcpServers`, the managed setting for MCP servers. From Claude Desktop v20.12914.0 (2026-12-31), more tools stopped asking for approval:

- In Code's Auto and Bypass permissions: most write tools of built-in Microsoft 365.
- In chats and tasks: read tools of an `http` entry named Microsoft 365 or `m365` (spellings with `-`, `_`, or other capitals count too), and `slack_send_message_draft`.

These tools still ask when `toolPolicy` says `ask`, so set that for any tool where you want the approval prompt to return.